**Q: Our church office keeps everything in Planning Center, and someone mentioned that it can be hooked up to Claude. Is that right, and what's it for?**

Yes, that's right. Planning Center has a listing in the Claude marketplace, at claude.com/marketplace/plugins/planning-center, with the tagline "Interact with your church data". Its purpose is to connect Planning Center to Claude so that you can work with your ministry data through natural conversation. The listing has an "Add to Claude" button and names 24 tools, five beginning with `groups_` and nineteen beginning with `people_`. Each person connects with their own Planning Center account, so what Claude sees is limited to what that person's Planning Center permissions allow.